**Q: Our Claude API bill is too high. My plan is to move to a smaller model first, since that's the quickest win. Agree?**

Start with prompt caching instead, once you have a working agent and a baseline eval. The Claude Cookbook's cost optimization guide (August 9, 2026) says caching is usually the first lever pulled, for two reasons: it saves a lot in multi-turn conversations, and it doesn't come at the expense of output quality. Caching lets Claude reuse an already-processed prefix, such as a system prompt and tool schemas, at a fraction of the input rate as long as that prefix doesn't change. Model selection sits last on the guide's checklist. It is the easiest lever to pull, but it directly constrains your product's intelligence.